**Testing whether a new review rule helps**

To learn whether a new rule improves Claude Code's `/code-review`, a developer can compare eval results from before and after adding it. The first run, over old pull requests whose bugs were later fixed, reveals what the review missed. A rule aimed at those missed bugs goes into the `REVIEW.md` file, and the eval is run a second time. That eval comes from `/eval-builder`, the Claude Code command Anthropic put into beta on December 14, 2026.